`server/discover` is the discovery RPC (remote procedure call) that SEP-2575 (created 2025-06-18, Final) defines for the stateless Model Context Protocol (MCP). It offers a unified RPC interface that works consistently on both the HTTP and STDIO transports. Its role overlaps with the MCP Server Card (SEP-2127), a `.well-known/mcp.json` document for HTTP-based discovery. The SEP retains both on purpose and says that their content should be aligned where applicable. Because the SEP is kept as a historical record, the current MCP specification takes precedence.